**Allowing experimental Code Mode in sandboxed sessions**

Administrators of Claude Desktop on 3P can let users switch on the experimental Code Mode in Code sessions where the sandbox is in use. The trade-off is that Claude's scripts then execute outside the sandbox. Should misleading content in a file or web page influence Claude, a script could use the user's full access and contact hosts that `allowedEgressHosts` does not list. The boolean key that grants this permission is `codeModeWithSandboxEnabled`; it dates from version 19.39161.0, and the Admin Console does not offer it.